**What choices do I get for where Claude runs on Claude Platform on AWS, and does the choice change the price?**

You have two inference geographies, which determine where model inference takes place. With US, inference remains inside US data centers, and pricing is multiplied by 1.1x. With Global, a request can be routed to any data center that Anthropic operates worldwide, and you pay standard pricing.

Select the geography per request through the `inference_geo` parameter, for example `inference_geo="us"` in the Python SDK. That parameter works on Claude 4.6 and later models. A request that leaves it out takes the workspace's `default_inference_geo` when one is configured and falls back to `global` when none is.